The brand-voice-enforcement skill of the Brand Voice plugin gives Claude four steps for every piece of content, based on a brand's "We Are / We Are Not" table of traits and boundaries. Claude is to check each "We Are" attribute, check each "We Are Not" boundary, revise the specific passage if a boundary is crossed, and find a natural place to express a missing attribute. Not every attribute has to appear in every piece, so the skill says to prioritize the 2-3 most relevant to the content type and audience.